Anthropic's aggregate data on Claude Code usage, covering March to September 2026, found that the number of prompts per session held steady while the work done on each prompt grew. Across that usage, Claude worked 3.3x longer on each prompt and made more than 40% more model calls per prompt. Interruptions fell by 68%. Anthropic published these figures in its article on Claude Opus 5.5 and context-heavy coding sessions.